To learn which answer to an `agent.mcp_elicitation` event took effect in a Claude Managed Agents session on Amazon Bedrock (beta), look in the session's event list, not a child thread's, for an event with the matching `mcp_elicitation_id`. Only the applied answer is recorded there. The Send Events response cannot settle the question, because it echoes every answer, applied or not, and a repeated answer also gets a 200 on a session that accepts events. The echoed entry's type is `BetaManagedAgentsBedrockUserMCPElicitationResponseEvent`.